An application that keeps sending Claude the same material, such as one fixed system prompt on every call, can cut both response time and cost on the Claude API. The feature that does this is prompt caching. A developer deciding whether to enable it should check whether the content really recurs unchanged, because caching helps only with identical repeated content. Requests that share no identical content gain nothing from it.